**I can't find Text Completions in the new Go SDK or in `ant`. Was it renamed?**

No, it was removed. With the move to Claude API version `2026-10-21`, the legacy Text Completions API is dropped from the TypeScript, Go, Java, and Ruby SDKs and from the `ant` CLI. Newer models and features don't support Text Completions, so rewrite those calls for the Messages API, which takes a `messages` list of turns with a `role` and `content`. In cURL, a Messages request looks like this:

```bash
curl https://api.anthropic.com/v1/messages \
  -H "x-api-key: $ANTHROPIC_API_KEY" \
  -H "anthropic-version: 2026-10-21" \
  -H "content-type: application/json" \
  -d '{
    "model": "claude-opus-5-6",
    "max_tokens": 1024,
    "messages": [{"role": "user", "content": "Hello, Claude"}]
  }'
```